A platform developer is logging which chat attachments his cleanup job removed, and the confirmation shows the same identifier under two names. He wants to know which one to store. In the Claude Compliance API, deleting a chat file returns a `FileDeleteResponse` object:

```
type: optional "claude_file_deleted"
claude_file_id: string
id: string
```

`type` is an optional constant string confirming deletion, with the default "claude_file_deleted". `claude_file_id` is the ID of the file that was deleted. `id` is deprecated and always has the same value as `claude_file_id`, which should be used instead. He changes his logger to read `claude_file_id` from the response to `DELETE /v1/compliance/apps/chats/files/{claude_file_id}`, and the recorded values stay the same as before.